**Q: I'm new to the code-modernization plugin and have to brief my VP. What does the modernize-assess write-up contain?**

For a single system, the command writes `analysis/$system/ASSESSMENT.md`, with `$system` being the system's name. It has nine parts:

- **Executive Summary**: 3–4 sentences on what the system is, how big, how risky, and the headline recommendation.
- **System Inventory**.
- **Architecture at a Glance**: a domain table that refers to the diagram.
- **Production Runtime Profile**, or "no telemetry available".
- **Technical Debt**: the top 10 items.
- **Security Findings**: a CWE table.
- **Documentation Gaps**: the top 5.
- **Relative Scale**: the complexity index and KSLOC, for ranking only.
- **Recommended Modernization Pattern**: one pattern with a rationale.

Discovered credential values are masked throughout the file.